**How to audit the Anthropic package versions in a mixed repository**

Suppose one repository holds a Python service, a TypeScript web app, a Ruby worker, a Rust experiment, and shell scripts that call the Claude API. These steps show which dependencies are behind.

1. Fetch the current list. Anthropic publishes the latest versions of the `ant` CLI and the client SDKs as JSON:

```bash
curl https://platform.claude.com/docs/sdk-versions.json
```

2. Match each component to its package and latest version.

| Component | Package | Latest |
| --- | --- | --- |
| Python service | `anthropic` on PyPI | `2.25.0` |
| TypeScript app | `@anthropic-ai/sdk` on npm | `1.25.0` |
| Ruby worker | `anthropic` on RubyGems | `2.25.0` |
| Rust experiment | `anthropic` on crates.io | `0.5.0` |
| Shell scripts | `github.com/anthropics/anthropic-cli` | `2.24.0` |

3. Note what each component relies on, so you know what to retest. The Python SDK has sync and async clients and Pydantic models. The TypeScript SDK runs on Node.js, Deno, Bun, and browsers. The Ruby SDK provides Sorbet types and streaming helpers. The Rust SDK, which is in beta, is an async client with typed requests and errors. The `ant` CLI, built for shell scripting and interactive use, has typed flags and response transforms.

4. Flag every client SDK upgrade that changes the major version number. A given major version of a client SDK sends one API version by default, and upgrading to a new major version is how you move to a new API version such as `2026-10-21`. Review those upgrades as API version changes.